A warehouse-automation team saves each Claude request to a database so that another worker can continue it later. The continued calls fail with `resumption_request_changed`, although nobody edited a value.

The likely cause is key order. The team uses Resumable Messages, the Claude Messages API beta (header `resumption-2026-10-08`) that continues a stopped turn with a resumption token. A resuming request must keep the JSON keys in `tools` and `output_config` in the same order as before. Some JSON libraries and databases reorder keys, and the request can then return `resumption_request_changed`.

The team should compare the original body with the reloaded one and look at key order inside those two fields. The fix is to store and serialize `tools` and `output_config` in a way that preserves the order, for example by keeping the original JSON as plain text.